A volunteer at a local theater group is wiring up a tool that manages the live broadcast of their Zoom readings, and he wants to know which permissions that requires. The Zoom plugin, a partner-built Claude plugin in Anthropic's knowledge-work-plugins repository, lists them under live streaming in its granular OAuth scopes reference. Updating a livestream is covered by `meeting:update:livestream`, updating livestream status by `meeting:update:livestream_status`, and getting livestream details by `meeting:read:livestream`. Each of these is also given with `:admin` and `:master` suffixes. The fourth endpoint, getting a meeting's join token for live streaming, uses `meeting:read:live_streaming_token`. Its one suffixed form is `meeting:read:live_streaming_token:admin`, and no `:master` form is listed. Its resource name is spelled `live_streaming_token`, with underscores, unlike the single word `livestream` in the other three.